**Q: I pasted a new block at the bottom of the settings file for our self-hosted Managed Agents server, and now the log says `a key is written twice`. I figured the later block would just win. Doesn't it?**

No, the duplicate is reported as an error. On a self-hosted Claude Managed Agents server, `a key is written twice` tells you that two sections in the settings file share one name. For example, you might have added a second `mail` section while setting up risk detection emails, when the file already had one higher up.

Merge the two into a single section that holds the settings you want, and then restart the server. The message appears in the server log, like the other settings errors.